**`generated-app/agent_state.json` in the long-horizon coding agent demo**

`generated-app/agent_state.json` is the state file that `claude_code.py` uses to signal completion in anthropics/riv2025-long-horizon-coding-agent-demo, an archived repository. When a session completes normally, the script writes `desired_state: "pause"` to this file on EFS. The file is still present when the next session starts, for two reasons: the EFS storage at `/app/workspace/agent-runtime` persists across container restarts, and `git pull` does not remove untracked files.